How thinking blocks work, how they are displayed, how they stream, and how they are billed are questions with one shared set of answers on Claude Platform. The rules written for adaptive thinking cover the deprecated fixed-budget mode too. That mode is extended thinking, selected with the `"enabled"` thinking type and sized with `budget_tokens`, and it matches adaptive thinking on blocks, display, streaming, and billing.